Starting another session is not a dependable way to shed an old proxy in Claude Desktop on 3P, because the app can pass the same remembered proxy to each new one after the device moves off that proxy's network. To make the app forget the proxy it was given for the inference endpoint (the gateway URL or provider endpoint), the user quits Claude Desktop and opens it again.